List Session Resources, the beta Claude API endpoint at `GET /v1/sessions/{session_id}/resources` for Managed Agents sessions, lists three request headers, and each is marked optional. `anthropic-version` takes a string. `anthropic-beta` takes an array of AnthropicBeta values. `anthropic-workspace-id` takes a string. The Claude API curl example sends the first two, with the values `2026-10-21` and `managed-agents-2026-04-01`.